To revoke someone's access to a shared Claude project on a Team or Enterprise plan, remove that person in the project's sharing settings. The removal works either before or after the project is archived. Archiving alone will not do the job: it keeps every member, permission level, and piece of project knowledge, and all of it returns unchanged when the project is unarchived.